Confidential information memorandums (CIMs) and data rooms are the materials from which a deal team can have a model built. Working from them, Claude can be asked to produce a leveraged-buyout model, a credit model or a cap table. Anthropic presents this as a front-office research and diligence use of Claude in its guide titled "The AI investment firm."